**No product field in my plugin usage rows. Why?**

*I want plugin use broken down by surface, including plain chat.*

The `product` field appears in the Claude API's beta Get Plugin Usage response only when the request groups by it, so add `group_by[]=product` to your call to `GET /v1/organizations/analytics/plugins`. Ungrouped rows omit it.

Plain `chat` won't be among the results. On this endpoint `product` takes just three values: `cowork`, `claude_code` and `chat_cowork_unified` (Chat and Cowork unified, which is Cowork's features inside claude.ai chat). Those are the only surfaces with plugin attribution, so other product names used elsewhere in organization analytics, such as `chat` or `office_agent`, never occur on `/plugins` rows.